Structured results from DrugBank's Biopharma OS come back to Claude through `run_query`, while the shape of the data is available from `explore_schema`, which returns the data schema. Usage guides are loaded with `list_drugbank_skills` and `get_drugbank_skill`. All of this querying is read-only, according to the Claude marketplace listing for the connector that provides these tools, DrugBank.